**`error.details.error_code` on Update Workspace Member**

`error.details.error_code` is the field of the response body in which the Claude API's Update Workspace Member endpoint reports its specific error codes. The listed codes are `workspace_member_limit_exceeded` (HTTP status 400) and `sandbox_egress_restricted` (HTTP status 403). These are not the only possible failures, because the endpoint can also return the general HTTP errors that any Claude API method can return.